**Q: Can I see when individual users link up to our GitHub Enterprise instance or drop off it? I tried joining these events on the configuration ID and my script crashed on a null.**

Yes, the Compliance API feed at `GET /v1/compliance/activities` has two types for that. `ghe_user_connected` (the `GheUserConnected` object) records a user connecting to a GitHub Enterprise (GHE) instance, and `ghe_user_disconnected` (the `GheUserDisconnected` object) records a user disconnecting from one.

The crash is explained by the schema: in these two types `ghe_configuration_id` is optional and may be null. That differs from the admin events such as `ghe_configuration_created`, where the ID is a non-optional string. Check for a missing or null value before joining.